**Merchant Center changes that wait for approval**

Finding disapproved products, updating products, promotions and shipping, and getting reports on product performance, price benchmarks and best sellers are all Google Merchant Center tasks that one Claude marketplace listing says can be done in Claude. The same listing says that each change is held until the user approves it. These claims describe Markifact's Google Merchant Center MCP, the integration behind the plugin named Google Merchant Center by Markifact.